# How to start the old server on Kubernetes after a database restore

This procedure applies to self-hosted Claude Managed Agents on Kubernetes. It begins once the backup has been loaded and renamed to take the place of the current database. The "old" release is the one that the backup came from. If you restore without changing releases, it is the release that you already run.

**1. Supply both encryption keys if you rotated.** After a rotation since the backup, the server's Secret must hold two values. `CMA_STORE__CREDENTIALS_ENCRYPTION_KEY` takes the newest key. `CMA_STORE__CREDENTIALS_ENCRYPTION_KEYS_RETIRING` takes the key that was in use when the backup was taken.

**2. Check the version.** A release earlier than 0.16.0 has earlier service and command names. Use those names from this point on.

**3. Deploy the server chart alone.** Sandboxes stay off so that you can correct the restored records first. In the old archive's top directory, run:

```bash
helm upgrade cma-server kubernetes/server/chart --namespace cma-server -f cma-server-values.yaml --wait
```

With autoscaling, the usual `helm upgrade` leaves stopped servers stopped, and a separate two-step procedure for autoscaled servers starts them. If the command fails even though the servers are ready, check the dispatcher's environment key. The dispatcher manages sandboxes, and its key might be newer than the backup.

**4. Open a connection to the server.** Store the name of the server's Deployment in `$server`, then forward its port:

```bash
server=$(kubectl -n cma-server get deployment -l anthropic.com/role=server -o jsonpath='{.items[*].metadata.name}')
kubectl -n cma-server port-forward --address 127.0.0.1 svc/$server 8400:8400
```

Leave the forward running. Open a second terminal, point your client at the server there, and use that terminal for the remaining work.